**Q: I'm reviewing what Claude gets access to when we connect Mem0. I count 11 tools, including more than one for deleting things. Is that correct?**

Your count is right. Mem0, the persistent-memory plugin on the Claude marketplace, lists these 11 tools:

```
add_memory
search_memories
get_memories
get_memory
update_memory
delete_memory
delete_all_memories
list_entities
delete_entities
list_events
get_event_status
```

Three of the names begin with "delete": `delete_memory`, `delete_all_memories` and `delete_entities`. Seven of the 11 names refer to memories, two refer to entities (`list_entities` and `delete_entities`), and two refer to events (`list_events` and `get_event_status`). Note that `get_memory` and `get_memories` are separate tools despite their near-identical names.